**Q: The Bluenote case study apparently quotes a physician. Who is he, and what's his view of AI agents in drug development?**

He is Dr. Eliezer Katz, Chief Medical Officer of Eledon Pharmaceuticals, who spent 20+ years as a transplant surgeon. Anthropic's case study on Bluenote, a builder of Claude-powered agents for life sciences, quotes him as excited to see reliable and intelligent AI agents redefine drug development timelines. He said: "Across critical functions like Clinical Operations, CMC, and Safety, we can streamline operational complexity—all while preserving the quality standards that ensure patient safety." His surgical career, he explained, taught him that time is the most precious resource for patients waiting for better therapies, and he sees shorter timelines as giving patients back days of quality life.